IP allowlist endpoints are part of the administrative API surface on Claude Platform and are in beta. They are open to both organization types that the Admin API serves: Claude Enterprise (claude.ai) organizations and Claude Console organizations. This sets them apart from Enterprise-only interfaces such as the Spend Limits API, the Plugins API and the beta Claude Tag API.